**Q: Our company wants everyone's Claude to follow the same house conventions. Can someone set that centrally, or does each person have to paste it in?**

It can be set centrally on Claude Team and Enterprise plans. An owner of the organization may write Organization instructions, which are org-wide guidance for how Claude works. They apply across each member's conversations, tasks and Code. Members still keep their own rules: Organization instructions operate alongside a person's Instructions for Claude, which cover every task that person runs, and any Project instructions, which cover a single Project. For Claude Cowork users, this makes the organization's guidance a third level added to the two levels they set themselves.